`medium` is the effort level to start from when replacing a thinking budget on Claude Sonnet 5.6. Effort, set through `output_config` in the Messages API, controls how much the model thinks and takes one of five levels: `low`, `medium`, `high`, `xhigh` or `max`. No fixed mapping turns a `budget_tokens` value into one of them, so test two or three levels. In Python, the first trial uses:

```python
thinking={"type": "adaptive"},
output_config={"effort": "medium"},
```